**I'm new to structured outputs with the Claude Java SDK. I stubbed out a response class, passed it to `outputConfig`, and got a validation error. Can't a class be empty for now?**

No. The Claude Java SDK derives a JSON schema from your classes, and each class has to contribute at least one property to it. If no field or getter can produce a property, validation fails. Check for these situations:

* The class declares no fields and no getter methods.
* Every `public` member carries `@JsonIgnore`, which excludes it from the schema.
* None of the non-`public` members has `@JsonProperty`, the annotation that would include it, so nothing is left to become a property.

One visible member satisfies the requirement:

```java
static class BookList {
    public List<String> books;
}
```

The rule applies to each class in the schema, so inspect nested ones as well.